Sending work to a self-hosted sandbox does not have to happen on the machine running the poller; a copy of the same `claude-lock.json` supplies the IDs. They are looked up by declaring file path, for example:

```sh
jq -r '.resources["./agents/sandbox-demo.md"].id' claude-lock.json
```

The environment ID sits under `./environments/self-hosted.yaml` in the same way. Anthropic's claude-quickstarts self-hosted Docker demo passes the two values as `--agent "$agent"` and `--environment-id "$environment"`, adds an `--initial-event` of type `user.message` carrying the first message's content, and hands all three to `ant beta:sessions create`.